**Which failures leave the outcome open?**

An orchestra's IT contractor is sorting upload failures for a rehearsal-planning plugin into two bins: "certainly nothing saved" and "go and look". She wants a rule for the second bin.

With the Plugins API on Claude Platform, three situations call for checking what the first attempt stored. One is a `5xx` response. Another is a lost response, where the request went out and no answer came back. The third is an error that might follow your own retry. By default the SDK can send one upload up to three times and show only the last response, so a final `429`, or a `409` with no `error_code`, can hide an earlier attempt that was stored.

One `5xx` is already settled: a `503` with `error_code: "registration_pending"` means that the files were stored.